A team that calls Claude through Microsoft Foundry finds the cost on its Azure bill, because this offering is billed through the Azure Marketplace. The invoice arrives monthly and covers usage that has already happened. Behind that invoice, metering runs on an hourly basis, and the amounts are expressed in a unit called the Claude Consumption Unit, abbreviated CCU.